The founder of a language-tutoring app keeps a cost spreadsheet. Each lesson resends the same long curriculum prompt to Claude Sonnet 5.5, and the sheet prices every reuse of that cached prompt at a tenth of the base input price. The October invoice came in lower than her forecast, and she wants to know why.

Prompt cache reads, the input tokens served from the prompt cache, became cheaper on Claude Sonnet 5.5 on October 7, 2026. The price fell from $0.20 USD to $0.10 USD per million tokens, or 0.05x the base input price where it had been 0.1x. Cache writes and all other prices did not change.

She should update the Claude Sonnet 5.5 row only. The price of a cache read differs by model, so one figure cannot be applied across the whole sheet.